A backend developer caches prompts for both short and long durations in a coding assistant, and he wants to know how many tokens go into each cache. The overall cache-write figure on his dashboard doesn't separate them.

Two Anthropic-specific OpenTelemetry attributes do. `anthropic.usage.cache_creation.ephemeral_5m_input_tokens` counts the tokens written to the 5-minute cache, and `anthropic.usage.cache_creation.ephemeral_1h_input_tokens` counts those written to the 1-hour cache. Both are integers.

He should plan around two limits. The attributes appear only on spans for Messages API requests, so other spans won't have them. And when a response is streamed, the Anthropic SDK's span counts only the tokens written before the first output token. For his streaming calls, anything written to either cache after output begins is missing from these two values on the SDK span.